**Q: Our team calls Claude through Microsoft Foundry, and another team uses Google Cloud. Can both rely on `strict: true` in production, or is it still in preview somewhere?**

Both can. Strict tool use, which makes Claude's tool inputs follow your JSON Schema, has stable status on every platform listed for it:

- Claude API
- Claude Platform on AWS
- Amazon Bedrock
- Amazon Bedrock (bedrock-runtime)
- Microsoft Foundry
- Claude Models on Google Cloud (Anthropic managed)
- Claude Models on Google Cloud (Google managed)

For the Google Cloud team, the status is the same in the Anthropic managed and the Google managed form. Each team still has to pick a model that supports the feature, such as `claude-opus-5-6` or `claude-sonnet-5-6`. The schema guarantee applies when the response's stop reason is `tool_use`.